Not knowing which model suits a task need not hold up a Claude Enterprise user, since the model can be changed partway through a conversation once more depth turns out to be necessary. The advice for that situation is to begin with the organization's default model. Where the organization follows Anthropic's recommended default, someone working in Claude Code or Claude Cowork begins on Opus, while someone in chat or the unified Claude experience begins on Sonnet.